`duplicate` and `mixed_sign` are the two values that block a total under the consolidated dataset contract of the claude-for-manufacturing plugin. The first is a `join_status` value: when a row is marked `duplicate`, any total that includes that key is blocked, and the consuming skill surfaces both rows. The second appears in `integrity_flags`, the column listing failed integrity checks: `mixed_sign` blocks any total of that record type's quantities. The other situations in the contract's table of missing-data behavior are marked as degrading rather than blocking.